A script that needs to reach files uploaded by many different people on a self-hosted Claude Managed Agents server can't rely on a `developer` or `user` role, since those roles cover only a person's own uploads and the files of sessions that the person can read. Reach across all files in the preview Files API belongs to two kinds of caller. Administrators are one, and the other is the server API key, whose reach is equally complete.